**Session viewer availability**

*We use Claude Platform on AWS. I assumed the Managed Agents session viewer was limited to the Claude API or to certain models. Do we need to switch it on somewhere?*

The session viewer, the Claude Console tool for inspecting what an agent did in a session, has no switch: it is always on for Claude Managed Agents. It is supported on both the Claude API and Claude Platform on AWS, and its status is beta on each. The beta covers every model, so it isn't restricted to particular ones.

The required beta header is `managed-agents-2026-04-01`. Access does depend on role, since only Developers and Admins can open the viewer.